**Delete a Credential and Archive a Credential**

Delete a Credential and Archive a Credential are listed as separate operations in the Claude API's beta Vaults API. The first sends the DELETE method to the credential's path. The second sends POST to that path followed by `/archive`. In both, `{vault_id}` identifies the vault and `{credential_id}` identifies the credential within it.

```
DELETE /v1/vaults/{vault_id}/credentials/{credential_id}
POST /v1/vaults/{vault_id}/credentials/{credential_id}/archive
```